**A Syracuse University staff member on Claude**

A staff member at Syracuse University, quoted in Anthropic's case study on the university's Claude deployment, said, "I can now make my vision happen." The comment described the person's ability to convey an idea directly instead of waiting for an IT team to implement it. Syracuse had given Claude licenses to all students, faculty and staff in October 2025.